`./memory_store_state.yaml` is the file for the memory store that serves as the agent's state in the daily-brief quickstart (anthropics/claude-quickstarts, built on Claude Managed Agents). The deployment attaches it with `access: read_write`. It holds bookmarks, ledger, notes, proposals and run records. Each source that the agent reads has a bookmark so that a late or skipped run loses nothing, and the ledger stops the agent repeating yesterday's items.

```yaml
  - path: ./memory_store_state.yaml
    access: read_write
    instructions: Your state. Bookmarks, ledger, notes, proposals, and run records.
```